**CreateSkill versus CreateVersion**

CreateSkill and CreateVersion are the two `POST` operations of the Claude Skills API. CreateSkill produces a brand-new skill. CreateVersion produces a new version of a skill that already exists, which is why its path contains a `skill_id`.

```http
POST /v1/skills
POST /v1/skills/{skill_id}/versions
```

The top line is CreateSkill and the bottom line is CreateVersion. Both require an API key and an `anthropic-version` header, and since the Skills API is out of beta, neither needs `anthropic-beta`.